**Where does the networking config go when I create a Managed Agents environment in TypeScript?**

I'm setting up my first environment for Claude Managed Agents (beta). Is `networking` a top-level argument, next to `name`?

**Answer:** It goes one level down, inside `config`, beside `type: "cloud"`. An environment is a reusable configuration template for the containers that sessions run in. This TypeScript SDK call creates a cloud environment on Anthropic's infrastructure:

```ts
const env = await client.beta.environments.create({
  name: "my_env",
  config: {
    type: "cloud",
    networking: { type: "limited", allow_package_managers: true, allow_mcp_servers: true },
  },
});
```

The `limited` policy denies network egress by default. Here `allow_package_managers: true` permits registries such as PyPI and npm, and `allow_mcp_servers: true` permits the MCP server endpoints configured on the agent. Notice that there are two `type` fields: the outer one picks the environment kind, and the inner one picks the network policy.